**`e.args` in a Claude Code mod's `command.run` hook**

`e.args` holds the text that the user typed after the command name when a Claude Code mod's `command.run` hook fires. If the user typed nothing after the name, it is an empty string. Running `/standup 3` therefore gives `e.args` the value `3`. The JavaScript hook below relies on the empty string to fall back to one day, and for `/standup 3` it returns `Summary for the last 3 day(s): ...`.

```javascript
on('command.run', { command: 'standup' }, async ($, e) => {
  return { text: 'Summary for the last ' + (e.args || '1') + ' day(s): ...' }
})
```